Priya maintains an internal dashboard for a logistics company. A teammate left her the ID of the credential store that one of their agents uses, and she wants to confirm that it is the right one before she shows it on the dashboard.

The Claude API has a beta endpoint for this lookup, called Retrieve a Vault. In Claude Managed Agents, a vault stores credentials for use by agents during sessions, and this endpoint fetches one vault when given its ID. It is a GET request to `/v1/vaults/{vault_id}`:

```bash
curl https://api.anthropic.com/v1/vaults/$VAULT_ID \
    -H 'anthropic-version: 2026-10-21' \
    -H 'anthropic-beta: managed-agents-2026-04-01' \
    -H "Authorization: Bearer $ANTHROPIC_API_KEY"
```

Priya sets `VAULT_ID` to the ID that her teammate gave her and reads the single vault that comes back.